**What happens if I ask Claude to rank the top 3 documents but the search only found 2? I'm adapting the cookbook's RAG re-ranker.**

You can get a repeat. In the recorded Level 3 run of the Claude Cookbook's "Retrieval augmented generation" guide (July 2024; Claude 3 Haiku generating, Claude 3.5 Sonnet judging), one question had 2 candidates while 3 were requested. The re-ranker replied "1, 0, 0", and the Python function `rerank_results` parsed that as `[1, 0, 0]`. Its checks skip non-numeric entries and drop indices that are too large, but they leave duplicates in place:

```python
relevant_indices = [idx for idx in relevant_indices if idx < len(results)]
reranked_results = [results[idx] for idx in relevant_indices[:k]]
```

Document 0 therefore appears twice in the results. If you want unique documents, add your own de-duplication before that last line.